Two engineers at a fintech startup each push an edit to the same Claude setup for Slack within a minute, and they want to know whose version survives. A third teammate tries editing a different setup and gets an error back.

Both answers come from the Claude Tag endpoints of the beta Organization API, where these setups are called Bundles. For Update Bundle, Update Bundle Plugins, and Update Bundle Repositories, the later of two updates wins, so the second engineer's values stand:

```
POST /v1/organizations/claude_tag/bundles/{bundle_id}
POST /v1/organizations/claude_tag/bundles/{bundle_id}/plugins
POST /v1/organizations/claude_tag/bundles/{bundle_id}/repositories
```

The teammate's error may have another cause. Some Bundles are managed in claude.ai, and an update of one of those through any of these three endpoints returns 400. If her Bundle is one of them, that is the status she sees.